`LayoutVideoElements()`, the layout function in the Zoom plugin's Custom UI example for the Zoom Meeting SDK on Windows (Anthropic's knowledge-work-plugins repository), has two cases. With no gallery elements, the active speaker element fills the whole window. Otherwise the active speaker gets the top 70% and the gallery elements split the bottom 30% into equal widths.

```cpp
if (galleryElements.empty()) {
    RECT activeRect = { 0, 0, totalWidth, totalHeight };
    pActiveElement->SetPos(activeRect);
} else {
    int activeHeight = (int)(totalHeight * 0.7);
    RECT activeRect = { 0, 0, totalWidth, activeHeight };
    pActiveElement->SetPos(activeRect);

    int elemWidth = totalWidth / (int)galleryElements.size();
    for (int i = 0; i < galleryElements.size(); i++) {
        RECT r = { i * elemWidth, activeHeight, (i+1) * elemWidth, totalHeight };
        galleryElements[i]->SetPos(r);
    }
}
```